"handoff" is a component of the Long Session plugin on the Claude marketplace. It writes or updates a handoff document so that a fresh Claude Code session can continue the current work without the current conversation. The plugin's listing says to use it when the long-session hook says context is large, or before executing a plan.